`settings-hipaa.json`, Claude Code's HIPAA settings example in anthropics/claude-code, hides `~/.npmrc` and the npm, Yarn, Corepack and Bun token variables from sandboxed commands. An install that needs a private registry token therefore fails in the sandbox. Yarn 1.x reads `~/.npmrc` on every run, so it fails whenever that file exists. Yarn and Bun configuration files such as `~/.yarnrc.yml` and `~/.bunfig.toml` stay readable, because those tools can't start without them. Registry tokens belong in the variables, not in those files.